**Can I build a hierarchy in Claude Managed Agents, where a director agent delegates to team leads and each team lead delegates to its own workers?**

No. Multiagent orchestration in Claude Managed Agents, which is in beta, allows one level of delegation. An agent's `multiagent` block is the setting that lets it hand work to other agents, and an agent that has this block set can't be listed by another agent. If your director names a team lead with `multiagent` set, in either `subagents.predefined_agents` or `workflows.predefined_agents`, the create or update request for the director fails with a 400 validation error. Flatten the design: list the worker agents directly on the agent that the session runs, and make sure none of those workers has `multiagent` set.